**Getting the database team to review migrations**

Yusuf looks after a repository where only three specialists should sign off on database migrations. They are listed in the GitHub CODEOWNERS file. He is now writing the repository's approval policy and wants those three named there for the migrations folder.

There are two mechanisms here. In GitHub, a branch rule can require a Code Owner's review. In Claude Approvals, the policy is a file in the repository that says who has to approve a pull request, and each rule's `seats` say who can give those approvals.

To name owners in the policy, Yusuf uses a people list in `seats` on their paths: a rule whose `paths` cover the migrations folder and whose seats draw on a people list of the three specialists. The **Claude Approvals** check blocks a merge only where he makes it required in GitHub.